Reasoning and answer arrive as different kinds of block in a Claude API response, and each kind has its own reader method in the Anthropic Ruby SDK. A script that displays both walks `message.content` once, prints `block.thinking` for the reasoning and prints `block.text` for the reply. What decides between the two is a `case` statement on `block.type`, shown here after an adaptive-thinking request to Claude Opus 5.6.

```ruby
message = client.messages.create(
  model: :"claude-opus-5-6",
  max_tokens: 16000,
  thinking: { type: "adaptive" },
  messages: [{ role: "user", content: "Solve: 27 * 453" }]
)

message.content.each do |block|
  case block.type
  when :thinking then puts "Thinking: #{block.thinking}"
  when :text then puts "Response: #{block.text}"
  end
end
```